**Q: I'm mid-session in Claude Code and forgot to launch with `--worktree`. Do I need to restart? And if I hop to another worktree later, is the first one deleted?**

No restart is needed. Ask Claude to "work in a worktree", and it creates one using its `EnterWorktree` tool. A git worktree is a separate working directory with its own files and branch, so the session gets its own copy to edit.

Switching later is safe too. Once Claude is in a worktree, it can move directly to another one under `.claude/worktrees/` by calling `EnterWorktree` with the target path. The worktree it left stays on disk, untouched.